`/brand-review` is the command in Anthropic's Marketing plugin that reviews content against a brand's voice, style guide and messaging pillars. The user runs it and pastes a draft:

```
> /brand-review
[paste your draft content]
```

What happens next depends on configuration. With the brand style guide configured in local settings, Claude checks the draft against voice, tone, terminology and messaging pillars. Without it, Claude asks about the guidelines or provides a generic review for clarity, consistency and professionalism.